Eligibility at the moment of first service is the condition to check before extending Enterprise Frontier Safeguards (EFS) to certain end customers, the term for a business's own customers. An end customer who isn't eligible at that point can't be served with EFS through the offering. Of the two classifications an offering can have, promptable and non-promptable, the one that restricts EFS to eligible end customers only is promptable.